**Q: We're converting our old shared project from Claude for Government Web into a skill. Who on the team does it, and what are the first steps?**

The person who created the project makes the skill, a reusable set of instructions that teaches Claude one task. In Claude Desktop connected to Claude for Government, that person prepares the project first:

1. Import the project.
2. Accept its instructions.
3. Make its files readable.

The docs page Replace shared projects describes those steps and supplies a prompt for the conversion. With the project ready, the creator opens it and pastes that prompt into the message box. Any files that teammates added to the project get attached to the message. After that, the creator sends it, and Claude begins by listing what the project contains.